**How a spawn, status or kill request reaches Python code**

When the lead agent in the Claude Cookbook's async subagents recipe (June 2026) calls `create_subagents`, some Python code has to start the helpers, since the tool definition holds only a name, a description and an input schema. The recipe, built on the Anthropic Python SDK and asyncio, defines three async handlers inside `run_spawn_lead`: `_create`, `_status` and `_kill`. Each is linked to its tool name in a dictionary, and the recipe's `run_agent` function receives that dictionary as `extra_dispatch`:

```python
extra_dispatch={"create_subagents": _create, "get_status": _status, "kill_subagents": _kill}
```